**Which credential lists work items on a cloud platform**

A team that reaches Claude through Claude Platform on AWS uses its AWS platform credentials to list an environment's work items. A team on Claude Models on Google Cloud (Anthropic managed) uses its Google Cloud platform credentials for the same call. On these two platforms the platform credentials take the place of the environment key, which is the bearer token used on the Claude API itself. The operation in question is List Work Items (beta), at `GET /v1/environments/{environment_id}/work`.